**Q: I jumped the gun and ran the Claude for Government Web import on my new laptop already. Now I have the zip from my old one. Will importing it give me doubles of my projects?**

It doesn't have to. Claude Desktop lets you use both imports: the one from Claude for Government Web and the zip file exported from your old computer. When the Web import has already run on the new laptop, Claude Desktop shows you a list of the projects found in both.

Select **Merge into existing** there, and each project appears just once. Overlap is expected if you ran the Web import on the old computer too, since the zip then carries those web chats and projects.